**Anatomy of a task entry in the Claude Cookbook tool evaluation report**

The "Tool evaluation" notebook in the Claude Cookbook, published September 10, 2025, runs agents against tasks from an evaluation file and writes a report. The notebook uses the Anthropic Python SDK, and its agent loop sets the model to `claude-sonnet-4-6`. Every task gets an entry with these fields:

- **Prompt**: the task given to the agent.
- **Ground Truth Response**: the expected answer.
- **Actual Response**: the answer that the agent returned.
- **Correct**: ✅ or ❌.
- **Duration**: the task's time in seconds.
- **Tool Calls**: how often each tool ran, with timings.
- **Summary** and **Feedback**: the agent's account of its steps and its critique of the tools.

Tool Calls is a JSON object keyed by tool name. Under each name, `count` gives the number of calls and `durations` lists one timing per call. The sample report's sphere surface-area task recorded this:

```json
{
  "calculator": {
    "count": 7,
    "durations": [
      8.916854858398438e-05,
      9.226799011230469e-05,
      8.7738037109375e-05,
      8.368492126464844e-05,
      9.083747863769531e-05,
      0.0001010894775390625,
      0.00010538101196289062
    ]
  }
}
```

Each timing there is roughly 0.0001, whereas the whole task lasted 20.41s. The standard deviation and pH tasks had similar per-call timings and ran for 28.69s and 38.37s. Executing the calculator therefore made up a negligible part of each task's duration.

The sphere entry also shows that the fields do not always fill in together. Its Summary read "N/A", yet the answer `304.65` matched the ground truth, the task earned ✅, and the Feedback appeared in full.